A late result, the `tool_result` that async tools on the Claude Messages API deliver for a call first answered with `status: "running"`, isn't always used. In rare cases Claude calls the same tool a second time instead. Whether that matters depends on the tool. If a second run would cost money or change something, the application shouldn't start the work again. It can answer the repeat call with the job that is already running, or with that job's stored result.